A consultancy installs its contract-clause drafting tool in each client's own Kubernetes environment, and no two look alike. For every install, the developer must tell Anthropic who vouches for the pods. In Claude API Workload Identity Federation (WIF), that party is the OIDC issuer, and the right one depends on the setup:

- Self-managed clusters (kubeadm, k3s, OpenShift, on-premise distributions): the cluster's API server.
- AWS EKS, Google Cloud GKE and Azure AKS: the provider-managed issuer URL.
- Clusters running SPIRE: the SPIRE OIDC Discovery Provider, in place of the API server.
- Any other distribution or managed provider: whatever issuer URL the cluster reports.

For that last group and for self-managed clusters, this command prints the URL:

```bash
kubectl get --raw /.well-known/openid-configuration | jq -r .issuer
```